`expected_content_sha256` is an optional parameter of DeleteMemory, the Claude Managed Agents (beta) operation that deletes a memory. A memory is a single text document in a memory store, which is workspace-scoped storage that persists across sessions. The parameter carries the content hash that the caller expects, and it is distinct from the `precondition` object, which only `update` accepts.

```http
DELETE /v1/memory_stores/{memory_store_id}/memories/{memory_id}
anthropic-beta: agent-memory-2026-07-22
```